`usage` is the object in a Claude Messages API response that reports token counts. It has the field `input_tokens` for the input side and `output_tokens` for the output side. A shell script that has saved the cURL response in the variable `response` can read both with `jq`:

```bash
input_tokens=$(echo "$response" | jq -r '.usage.input_tokens')
output_tokens=$(echo "$response" | jq -r '.usage.output_tokens')
```